**Am I missing a field in the error body that says why federation was denied?**

*I've dumped the whole response from the Claude API token exchange and logged it three different ways. All I ever see is a generic auth error. Surely the reason is in there somewhere?*

You haven't overlooked anything. A failed Workload Identity Federation exchange can return a `401` of type `authentication_error` with the message `Authentication failed`, and that response is opaque. The deny reason appears in the Claude Console, on the authentication history page at `https://platform.claude.com/keys/workload-identity?tab=history`. Open that page after a rejected exchange, read the reason, and start your troubleshooting from it.